**An upload overtook a version held for scanning**

Imagine a version of a Claude Enterprise plugin saved in claude.ai and held until its content scan finishes. Your pipeline then uploads a build through the Plugins API, and that build is served. The held version no longer goes live by itself; somebody has to choose it. Looking at the plugin object will not tell you how its scan went, because that object reports only the served version's `content_scan`. Fetch `GET /v1/organizations/plugins/{plugin_id}/versions/{version}` for that. The held state that your upload cancelled is known as a wait.